**Claude for M365 served from a new address**

Claude for M365 gets a new, empty store when it is served from a different host, a different port, or over `http` instead of `https`. Each of those changes alters the address that browser storage is keyed to, so the add-in reads and writes somewhere else. The previous store is not deleted; it still exists on the device, but nothing reads it.